A small team building a recipe app for iOS 27 has Claude answering cooking questions through the same session code that drives Apple's on-device model. They now wonder whether every Claude API option they have read about is reachable from Swift.

It isn't. Claude for Foundation Models, the beta Swift package that makes Claude a server-side language model in Apple's Foundation Models framework, surfaces only those Messages API capabilities that the framework's provider protocol can express. A feature with no representation in Apple's protocol is not available through the package.

The team keeps `respond(to:)`, streaming, guided generation and tool calling through `LanguageModelSession`. The package is not a general-purpose Messages API client, so for direct Messages API access they would turn to Anthropic's Client SDKs in another language.